**Edge-case testing for Claude Code slash commands**

A Claude Code slash command is a Markdown file, with optional YAML frontmatter, that can take arguments and run bash through the !` syntax. The command-development skill of the plugin-dev plugin, in the GitHub repository anthropics/claude-plugins-official, includes a reference called `testing-strategies.md`. One of its seven best practices is to test edge cases instead of only the happy path, and it lists concrete inputs to try. In the examples, `/cmd` stands for the command under test.

Arguments come first: empty ones, ones with special characters (spaces, dashes, underscores, slashes, nested quotes), a very long one, and unusual file paths.

```bash
> /cmd ""
> /cmd '' ''
> /cmd "arg with spaces"
> /cmd arg-with-dashes
> /cmd arg_with_underscores
> /cmd arg/with/slashes
> /cmd 'arg with "quotes"'
> /cmd $(python -c "print('a' * 10000)")
> /cmd ./file
> /cmd ../file
> /cmd ~/file
> /cmd "/path with spaces/file"
```

Embedded bash gets two groups of tests. The first group holds commands that might fail. The second holds commands with special output, which is either empty or very large.

```markdown
# Commands that might fail
!`exit 1`
!`false`
!`command-that-does-not-exist`

# Commands with special output
!`echo ""`
!`cat /dev/null`
!`yes | head -n 1000000`
```

The other six practices surround this work. An author should test early and often, validating during development, and should automate validation with scripts so that checks are repeatable. Other people should test the command before a wide release. Test scenarios should be documented and kept for regression testing. After release, the author monitors the command in production for issues and iterates on it using real usage data.